Three days to reach internal builds and roughly two weeks to reach 100% of users: that was the timeline for switching a primary care chart summary feature to Claude, according to Anthropic's customer story. Clinician workflows were not disrupted during the rollout. The small engineering group built on chart-search and Clinical Insights infrastructure it already had, and in several places it dropped workaround logic written for other model providers and made prompts simpler. The company was Elation Health, and the feature was its Clinical Insights.